# Troubleshooting: a Claude Code mod's `Link` or `Client` doesn't draw as expected

A Claude Code mod draws interface by returning elements from its `ui.render` hook. These entries cover `Link`, which draws a link from an `href`, and `Client`, a region drawn by a second file of the mod.

## The link works in the terminal but is plain text in the Desktop app or VS Code

The Desktop app and the VS Code extension check the `href`, and the terminal doesn't. A `Link` that fails any check draws as plain text. Compare your URL with these cases:

| `href` | Problem | Fix |
| :- | :- | :- |
| `http://example.com/docs` | Only `https:` and `http://localhost` URLs qualify | Use `https://example.com/docs` |
| `https://example.com/@ana` | Contains `@` | Write `https://example.com/%40ana` |
| `https://Example.com/docs` | Uppercase host | Lowercase the host |
| `https://example.com:443/docs` | `:443` on an `https:` URL | Drop the port |

The last two rows come from one spelling rule: the `href` has to equal what `new URL(href).href` returns, and the only difference allowed is a missing `/` after the host. A space in the URL breaks the same rule. A development address such as `http://localhost:3000` is accepted.

## A dimmed line appears where the `Client` should be

In the terminal, a line such as `my-mod: Client client/spinner.js: boom` means that the file the `Client` runs has failed. The line stands in for the `Client` alone, and the other elements of your drawing stay visible.

To react to the failure, handle the `ui.fault` event, which your hooks receive when the file fails to load, draw, or run. When a mod handles it, Claude Code draws the render site (the pane, band, or other place the mod draws in) again. `ui.fault` needs Claude Code v2.1.289 or later.